**Where thinking tokens are counted in the Message Batches API**

Tokens that Claude spends on thinking are charged against the generation limit of the request that produced them. In the Claude Message Batches API, which processes many Messages API requests at once, every request carries its own `params` object, and the `thinking` setting lives there. The limit that thinking tokens use up sits in the same object: it is `max_tokens`. Size that value with room for both the thinking and the answer that follows it.